**Showing, syncing or correcting an agent's memories**

Suppose you want a "What we know about you" page for customers, a copy of the agent's notes in your own database, or a way for a human reviewer to fix a detail the agent recorded incorrectly. All three rest on the same capability in Claude Managed Agents: your application can read, edit, and delete memory documents through the API of the memory store, the container of text files the agent writes to. This feature is in public beta.